**Avoiding a second copy of an agent in CI**

A developer creates an agent locally with `ant apply`, the command added to the `ant` CLI in version 1.30.0 on September 3, 2026, and wants the CI run to modify that agent rather than make another. The same wish applies to environments, skills, memory stores, and deployments. The step that achieves it is committing the lockfile the command wrote, `claude-lock.json`.